**I assumed a plugin like DirectBooker only covers the big chains. I usually prefer small boutique places, so it's probably not for me?**

That assumption is mistaken, going by DirectBooker's description of its Claude plugin. The company says it helps find rates for independent and boutique hotels as well as hotels from all major hotel brands worldwide. The brands it names in its Claude marketplace listing are Best Western, Choice, Hilton, Hyatt, Marriott and Radisson, followed by "and more," so those six are examples and not the whole set. A traveler who prefers a small independent property is within the scope DirectBooker describes, alongside someone loyal to a large chain.